**Restoring a Claude Tag connection whose gateway was removed**

After a gateway is removed in Claude Tag's Federated agent access, its connection stops working but remains in the bundle, so you don't have to rebuild it. Registering the identical address again is what makes it work. Don't expect to see that bundle among the choices in the bundle step, because the list leaves out bundles that already hold the gateway. To start, go to the **Gateways** section and click **Connect a gateway**.